An assistant that "challenges your thinking, identifies overlooked areas, and offers valuable suggestions" instead of only providing information is how Olga Pirog of IG Group characterized the AI her company chose. She credited its natural way of communicating with winning over colleagues. Anthropic's case study on IG Group names a grasp of nuance and context as the deciding distinction in the company's evaluation, and the AI in question is Claude.